**My CFO is skeptical of ROI stats. When Anthropic's 2026 State of AI Agents Report says 80%, does that mean returns companies were already seeing, and not forecasts?**

Yes, that is how the report presents it. In the late-2025 survey by Anthropic and the research firm Material, 80% of organizations, or 8 in 10, reported that their AI agent investments were already delivering measurable economic returns. The report described this as "not projected value or pilot results, but actual ROI," where ROI means return on investment. Expectations were counted separately: another 1 in 10 said they expected agents to deliver more economic impact in the future. The 80% reflects what organizations reported and believed about their own results.